**Q: MCP Python SDK: is there one decorator for fixed resources and a separate one for parameterized resources?**

No, one decorator covers both. In the Python SDK for the Model Context Protocol (MCP), you define a resource, meaning data your server exposes to clients, with `@mcp.resource()`. You give it the resource's URI and a `mime_type` that hints at the kind of data returned.

The URI is what differs between the two types. A direct resource has a static URI, and a templated resource has a URI with parameters in braces:

```python
@mcp.resource(
    "docs://documents",
    mime_type="application/json"
)
def list_docs() -> list[str]:
    return list(docs.keys())

@mcp.resource(
    "docs://documents/{doc_id}",
    mime_type="text/plain"
)
def fetch_doc(doc_id: str) -> str:
    if doc_id not in docs:
        raise ValueError(f"Doc with id {doc_id} not found")
    return docs[doc_id]
```

Here `docs` is the server's collection of documents, keyed by ID.